**I've spent an hour looking for "the" Ohio Medicaid provider manual, and Maryland's too. Surely each state has one central manual and I'm just missing it?**

Neither has one, according to the state Medicaid policy checklist in the fraud-detection skill of Anthropic's anthropics/healthcare repository. Ohio has no single manual. Its policy consists of the OAC 5160-xx chapters, published as HTML, plus ODM billing-guideline PDFs, and the checklist warns that the `static/*` paths need a browser. Maryland has no manual hub either. Its policy is the COMAR 10.09.xx chapters, published as per-section HTML, plus scattered MDH manual and fee-schedule PDFs. For Maryland, the checklist records that curl succeeds with no login.